**Prompt review: asking Claude for budget reallocation advice**

*Draft prompt:* "Here is my Q3 campaign data. Summarize how we did."

**Comment 1: the goal points backward.** The "Analyze campaign performance" use case on Claude Academy, a marketing task of about 10 minutes in Claude, aims at identifying the best and worst channels and getting specific budget reallocation recommendations for next quarter. The draft asks only for a historical summary. It should say explicitly that actionable recommendations are needed, covering what works, what does not, and where to reallocate resources.

**Comment 2: no output is named.** Claude can be told to create Excel dashboards and Word documents. In the Academy example, the Word analysis ran 10-15 pages. It covered an executive summary, top performers with their success patterns, underperformers with their root causes, and strategic recommendations laid out as a Q4 action plan.

**Comment 3: business context is absent.** To make helpful recommendations, Claude needs context such as current and target metrics and industry benchmarks.

*Revised prompt:*

> I'm running three campaigns targeting different customer segments. I have Q3 data showing impressions, clicks, conversions, and spend across social, search, and email.
>
> Analyze performance and tell me which campaigns and channels are working, where to reallocate budget for Q4, and what patterns I'm missing across segments.
>
> Create a dashboard and analysis report. I need to know what to do differently next quarter.
>
> Context: Our target ROI is 300%+. Enterprise customers have 3x higher LTV than SMB. Industry benchmark is 200-250% ROI. I can shift up to 30% of budget based on performance.